**Walking Claude through a hidden-talent story**

To have Claude explore choices before writing about a character's hidden talent, a prompt can order the work in four stages. Claude first brainstorms 3 talents that would create dramatic tension, then picks the most interesting one. Third, it outlines a pivotal scene revealing that talent. Last, it brainstorms 3 types of supporting character who could increase the impact of the discovery. A numbered sequence like this is an example of process steps.